**I assumed the Fragua Data USA plugin for Claude was just a connector to their API. Is that all it contains?**

No, it has two parts. The Fragua Data USA plugin in the Claude marketplace includes a connector and also a skill. The connector is named Fragua Data Usa, and it connects to `apiv2.atlas-reanalytics.com`. The skill is named `fragua-data-usa`, written in lowercase with hyphens, and it answers questions about U.S. real estate markets and demographics by using that connector. The names are easy to confuse because they differ only in capitalization and punctuation: Fragua Data USA is the plugin, Fragua Data Usa is its connector, and `fragua-data-usa` is its skill.